**Q: The Compliance API 403 lists two scopes. Must my key have both?**

One is enough when the label is `Needed one of:`. That label comes from a read endpoint, which accepts any single scope in the list. One of the entries is `read:org_audit`, a read-only audit scope that covers every Compliance API read endpoint, so it appears in each read endpoint's list next to the more specific scope, such as `read:compliance_activities`.

The other label, `Needed:`, comes from a delete endpoint. It names a scope that the endpoint requires, with no alternatives. Because `read:org_audit` is read-only, it does not stand in for that scope.

Compare either list with the one after `Got:`, which shows the scopes that your key carries.